Devika leads design for a banking app's redesign. She has a folder of interface screenshots and a written list of accessibility rules, and her current method is to keep the list open on one monitor while she clicks through images on the other. She assumes automated image checks are only for marketing teams.

Claude Opus 5.5 can check any folder of images against a written set of rules. The rules might be brand guidelines for marketing assets, a style guide for a batch of design exports, or, as in her case, accessibility rules for UI screenshots. The model holds the rules document and the images together and compares one against the other across the whole folder. Devika puts her rules file beside the screenshots, points a Claude Cowork project at that folder, and asks Claude to check every screenshot against the rules.